After `/team-onboarding` finishes writing an onboarding guide in Claude Code, the guide can be shared with colleagues through a link. The `ONBOARDING.md` file is uploaded, and the resulting share link is one that teammates can open in Claude Code themselves. This step is for claude.ai subscribers on a Team or Enterprise plan, and the tool that performs the upload is `ShareOnboardingGuide`.